# Back-of-envelope: how many reads does a full channel listing cost?

Suppose a Slack workspace has 3,000 channels to list through the Claude Tag API (beta, Claude Enterprise organizations only), using cURL. How much of the rate limit does that take?

**The budget.** Each page is one `GET`, and every `GET` draws on the organization's read budget: a burst of 120 requests, refilled at 2 per second. `POST` and `DELETE` requests use a different budget (burst of 60, then 1 per second), so the listing leaves it untouched. Both are shared among all the organization's keys and are independent of its other Admin API limits.

**The arithmetic.**

| `limit` | Minimum requests | Compared with the burst of 120 |
| --- | --- | --- |
| Omitted (20) | 150 | Above it |
| 100 | 30 | Well inside it |
| 500 | Not possible | Returns `400`, as does anything outside 1–100 |

These are minimums, since a page of channels can come back short or empty. Other keys may also be spending reads.

**Pages come in sequence.** Each response supplies the cursor for the following request in `next_page`. Send it unchanged as `page`, hold the remaining query parameters steady, and continue until `"next_page": null`. Cursors must not be constructed, parsed or modified, which rules out computing a jump to page 12. Choose `include_inherited` (stored or inherited values) at the start, because switching it midway returns `400`.

**No reversed order.** Lists run newest first by `created_at`, with no other order available. The most recently created channels appear early, and the oldest are reached only by walking to the end.

With cURL or the `ant` CLI's `--format raw`, you issue each request yourself. The SDK's auto-paginating iterator and the CLI otherwise request the extra pages for you.